**What Claude knows and what Claude can reach in "Claude Code: Advanced"**

Anthropic builds its "Claude Code: Advanced" workshop around a claim about skill. In its view, two things divide casual users of Claude Code from power users. One is agent orchestration, which involves subagents, parallel sessions and agents that complete long-running work without the user watching. The other is engineering the context that Claude works with.

Context engineering is taught under the title "Context that compounds," and it has three parts. The first is what Anthropic calls "CLAUDE.md done right," which includes nested, per-directory memory. The second is Plan Mode, which the workshop presents for high-stakes changes. The third is skills. Anthropic describes these as turning "your team's tribal knowledge into something Claude just knows."

A separate topic, "Claude wired into your world," deals with what lies beyond the files in front of Claude. Some tools and data are not visible to Claude from the filesystem, and the workshop covers MCP servers as the means of giving Claude access to them. The same topic takes in the plugins and the GitHub app that Anthropic considers worth installing on day one.

The two topics therefore answer different questions. "Context that compounds" concerns memory, planning and a team's own knowledge, while "Claude wired into your world" concerns connections to tools and data outside the filesystem.